# Worked example: two edits to one Claude API user profile

A platform keeps a user profile, the Claude API's record of an entity it serves, with the ID `uprof_011CZkZCu8hGbp5mYRQgUmz9`. Two changes are needed, and both use the beta Update User Profile endpoint.

**Step 1: identify the profile.** The ID, which has the form `uprof_...`, goes in the URL as the `user_profile_id` path parameter. Of the endpoint's optional headers (`anthropic-version`, `anthropic-beta` and `anthropic-workspace-id`), this example sends only the first.

```bash
USER_PROFILE_ID=uprof_011CZkZCu8hGbp5mYRQgUmz9
```

**Step 2: suspend the account.** The status lives in `account_status`, inside `external_user_details`:

```bash
curl https://api.anthropic.com/v1/user_profiles/$USER_PROFILE_ID \
    -H 'Content-Type: application/json' \
    -H 'anthropic-version: 2026-10-21' \
    -H "Authorization: Bearer $ANTHROPIC_API_KEY" \
    -d '{"external_user_details": {"account_status": "suspended"}}'
```

This body omits `access_type`, so the stored access type, `"application"`, is not affected.

**Step 3: change the access type.** The optional `access_type` parameter accepts `"application"`, `"passthrough"` or null, and replaces the stored access type when present. Repeat the command with this body:

```json
{"access_type": "passthrough"}
```

**Step 4: read the response.** Each call returns a `BetaUserProfile` object. The two edited fields appear as `access_type` at the top level and `account_status` under `external_user_details`. That nested object also contains `country`, `email_hash`, `entity_type`, `name_hash`, `onboarded_at` and `reference_id`. Other top-level fields include `id`, `type`, `name`, `metadata`, `policy_attestations`, `programs`, `created_at` and `updated_at`. The object also has `enforcement_status` and `enforcement_actions`, which are separate fields from the `account_status` that the platform states.